Plan on building, pinning digests, and applying the change twice if the forward proxy in front of your MCP tunnel stack in Claude Enterprise is switching to a different certificate authority (CA). The earlier pass takes place while the old CA is still in use, and its images are built with the outgoing and incoming certificates together. The later pass follows the switch and uses the new certificate alone. What differs between the passes is the content of `forward-proxy-ca.crt`, and the earlier pass is the sole occasion for that file to carry two CAs.